Amara built her session bot on a laptop and is now moving it to a rented server. The server has no display and no soundcard, and she isn't sure how a program that takes part in calls should handle audio there.

For headless Linux with no soundcard, the Zoom plugin's `video-sdk/linux` skill (in Anthropic's knowledge-work-plugins repository) gives a Zoom Video SDK bot two options. The first is to install PulseAudio:

```bash
sudo apt install -y pulseaudio
```

The second is to use a virtual audio speaker/mic in code, and this is the option the skill recommends. Its session join example shows the speaker being attached to `session_context`, the `ZoomVideoSDKSessionContext` object later passed to `joinSession`:

```cpp
ZoomVideoSDKVirtualAudioSpeaker* vSpeaker = new ZoomVideoSDKVirtualAudioSpeaker();
session_context.virtualAudioSpeaker = vSpeaker;
```

Amara takes the recommended route and adds those lines before her join call.